An operations director wants to know where the days go after a bad purchased part gets through: into finding the cause, or into handing the problem to the buyers. A single start-to-finish figure cannot tell him.

Claude for Manufacturing, an Anthropic plugin, keeps the dividing point. When its `root-cause-capa` skill emits the supplier-caused flag, the signal that purchased material is the leading candidate cause, Claude is told to stamp `determination_made_at` and explain it in one line:

*"determination_made_at is the middle timestamp of Chain 5's escape-to-RFQ metric; it cannot be reconstructed afterwards."*

Chain 5 is the sequence that the flag triggers, and RFQ means request for quote. The stamp separates investigation time from the sourcing handoff. Without it, the two periods collapse into one number, so it has to be recorded at the moment the flag is emitted.